**Format of `managed-mcp.json`**

`managed-mcp.json`, which deploys a fixed set of MCP servers in Claude Code, uses the same format as a project `.mcp.json` file. A top-level `mcpServers` object holds one entry per server. This example defines an `http` server and a `stdio` server:

```json
{
  "mcpServers": {
    "github": {
      "type": "http",
      "url": "https://api.githubcopilot.com/mcp/"
    },
    "company-internal": {
      "type": "stdio",
      "command": "/usr/local/bin/company-mcp-server",
      "args": ["--config", "/etc/company/mcp-config.json"],
      "env": {
        "COMPANY_API_URL": "https://internal.example.com"
      }
    }
  }
}
```

Any user on the machine can read the file, so API keys and other credentials don't belong in `env` blocks.